Complex research, analysis spanning multiple disciplines, and sustained autonomous operation across diverse knowledge domains are where teams of agents are said to be particularly effective. Three signals point toward such a team: steps that are difficult to predict, with a need to pivot or follow tangents; expertise demands that would overwhelm a generalist, given cited research that single agents fall off sharply when two or more distractor domains are present; and broad queries that chase several independent directions at once and gain substantially from parallel processing. These are the criteria for choosing multi-agent architectures in Anthropic's guide "Building Effective AI Agents."